**When a connector row shows an id instead of a name**

A Claude Enterprise administrator reading connector analytics may find rows labeled with an opaque id. The Claude API looks up a readable label for those rows when the request is served, drawing on the organization's connectors, even removed ones, and places it in `connector_display_name`. That label also works as the value in `filter[]=connector_name:{value}`. Sorting and pagination still run on the original value, because the stable key of every row from `GET /v1/organizations/analytics/connectors` (Get Connector Usage, scope `read:analytics`) is `connector_name`.